**Q: I script Claude Code with `claude -p` and have an async hook that calls a slow external API. Sometimes the call never finishes. Shouldn't a background hook keep going on its own?**

It doesn't outlive the session. An async hook, meaning a command hook with `"async": true`, is tied to the session that launched it in two ways. Claude Code delivers its results only while the session runs, and when a `claude -p` session ends, Claude Code kills any async hook that is still running. That would explain your unfinished calls.

When the work has to continue beyond that session, have the hook start a fully detached process to carry it out. Results still reach Claude only while the session is running.